**Q: I'm new to running our self-hosted Agent Proxy for Claude Code. A session tried a cloud storage copy and got a 403 saying "operator blocks S3 and Cloud Storage copies". Who's the operator, and is that Anthropic?**

The operator is whoever configures the proxy, which here is your side. A 403 whose body includes `operator blocks S3 and Cloud Storage copies` or `a call that its operator blocks` means the call is blocked by the proxy's `SELF_HOSTED_AGENT_PROXY_BLOCK_DANGEROUS_CLOUD_CALLS` setting, the variable that blocks dangerous cloud calls. You have two ways forward. If the response body names an alternative, use it. Otherwise, review the types of call that you block with that setting and decide whether this one belongs there.